**After `/claude-api preserved-thinking-migration` lists my prefix edits, how do I know which ones matter, and whether the fixes worked?**

Two steps of this `claude-api` skill subcommand in Claude Code answer that. The prefix is the `system` prompt, `tools`, and messages before a `thinking` block, and editing it invalidates the block.

In Measure, the skill replays the multi-turn sessions it captured, using `"drop_block"`. You learn which conversations lose `thinking` blocks, the turn where each loss occurs, and the reason. In Fix, the skill swaps every edit for the corresponding pattern from the Claude API documentation titled "Change tools or instructions without failing the prefix check". It repeats the measurement after each individual fix, so you see the effect of one change at a time.